During a partners' meeting, a senior planner objects to a colleague's proposal. He assumes that linking Schwab data to Claude means Schwab's software will begin producing recommendations for their clients.

Schwab's disclosures for the Schwab Advisor Services connector say otherwise. The connector "is not an AI model and does not itself generate advice, recommendations, or responses." Schwab describes it as a connection layer that enables authorized users to retrieve authorized Schwab data for transmission to approved third-party tools and AI services. Its role is to retrieve and pass along data, and the wording limits that role three times: the users are authorized, the data is authorized, and the receiving tools and services are approved. When an advisor reads an answer in Claude, the connector supplied Schwab data but did not write the response.